**Pass-through duties of a Claude API proxy**

A library, proxy or gateway in front of the Claude API has pass-through duties for preserved thinking, because anything it rewrites is a history edit that its users cannot see or fix. It forwards the caller's `anthropic-beta` values and `thinking.block_binding` unchanged and hands `input_transformations` back. Its options schema should not reject unknown keys, since that blocks callers from choosing `"drop_block"`. It also should not hide the preserved-thinking 400: code that catches the error, strips thinking and retries for the caller logs that it did so.